**Q: I've just installed the TRES Finance plugin for Claude Code. Is there something in it that knows which report I should pull?**

Yes, the `tres-report-advisor` skill recommends the right TRES report. It is part of the official TRES Finance plugin for Claude Code, which covers blockchain accounting workflows, ledger management and transaction analysis. The skill comes with a report catalog that describes itself as a complete reference for all 18 TRES Finance reports. For each report, the catalog gives the API type (an identifier such as `BASIC_RAW_TRANSACTIONS`), the Excel tabs, the key columns, the primary use cases and cross-references to related reports.